The **Import & export** page in Claude Desktop's **Settings** is where Claude for Government members start importing their data from Claude for Government Web, the web app. A member may find that the page is missing or that it says import is off. When that happens and the member's app is already up to date, the administrator should contact their Anthropic representative.